**Q: I hate fixing the same phrase over and over. When I edit an outreach draft in Anthropic's Small Business plugin, what happens to my correction?**

It gets recorded. After you edit a sequence, the outreach-composer skill tells Claude to fold every correction into the shared voice profile file, `../../../shared/voice-profile.md`, and then confirm in one line. The skill's example confirmation is:

```
Updated. Cut "just following up" from message 2 and noted it in your voice
profile so it won't come back.
```

The ending matters to the skill's design. According to the skill, the clause about noting the change in the voice profile so it won't come back is what makes it "feel like it is learning rather than being re-corrected every week."